**Q: I've never designed an interview before. If I use Tracy AI Interviewer in Claude, do I have to write all the questions myself?**

You don't have to start from nothing. Tell Tracy AI Interviewer, Qode's AI interviewer plugin for Claude, who you are interviewing and what you want to find out. From those two things it suggests a title for the interview, 5 to 8 questions, and the fields that each result should report. Those fields are what each participant's answers are later summarized against. You then review and edit the suggested questions in the chat, and once they are how you want them, you save the interview.